**What is "Microsoft Clarity Skills - Automations.app"? I came across the name and can't tell whether Anthropic built it.**

Microsoft Clarity Skills - Automations.app is a plugin listed in the Claude marketplace, and its maker is Automations.app, not Anthropic. The plugin bundles 14 Microsoft Clarity Agent Skills, which the listing describes as practical, and the marketplace files it under two categories: Product and Websites. The bundled skills have names such as clarity-accessibility, clarity-audit-brief and clarity-click-heatmaps, and each of these handles one kind of task in working with Clarity data on website behavior.